A freelance illustrator has two PDFs waiting for her name. One is a layout proof where the art director wants her initials on the page. The other is a licensing agreement that needs a legally binding electronic signature. She wonders whether one tool can handle both.

The `/pdf-viewer:sign` command of the PDF Viewer plugin, in Anthropic's anthropics/knowledge-work-plugins repository, places a signature or initials image on the page. That fits the proof, where she needs a visible mark.

The agreement is a different case. What `/pdf-viewer:sign` adds is only a visual signature image. It is not a certified or cryptographic digital signature. The plugin's README states: "For legally binding e-signatures, use a dedicated signing service." She can initial the proof with the plugin and should take the agreement to such a service.